**I figured the leaf index goes into the hashed JSON as an integer, and I normalize `reason_code` before serializing. Is either a problem?**

Both break the hash. Leaves in the Access Transparency transparency log (beta, Anthropic Compliance API) contain no numbers anywhere. `transparency_log_leaf_index` lies outside the leaf version's field set, as does `workspace_uuid`, and served fields outside that set are ignored.

Strings must not be normalized either. Every string value is taken byte for byte as the Activity Feed served it, and that covers `reason_code`, `created_at`, and `accessed_at`. A served `safety_review` stays `safety_review`. What remains is serialized as canonical JSON under RFC 8785: object keys sorted, no insignificant whitespace, and minimal string escaping.